An intern at a logistics company is drafting a bot that records the morning dispatch call. To save time, he plans to ask whether recording is allowed right after telling the bot to join, while it is still connecting.

That order runs into the first pitfall listed in the Windows local-recording guide of the partner-built Zoom plugin, found in Anthropic's knowledge-work-plugins repository. With the Zoom Meeting SDK, the app must already be in the meeting, with status `MEETING_STATUS_INMEETING`, before it checks recording permission.

The check should therefore wait for that status. The guide's own permission flow sits in a function named `onInMeeting`, which initializes recording and then tests whether the user is the host. The permission check on the recording controller looks like this:

```cpp
// false = local recording, 0 = current user
SDKError err = g_recordController->CanStartRecording(false, 0);
```